Claude Haiku 5.5 returns HTTP 400 on the Claude API for three request features. The first is `thinking: {type: "enabled", budget_tokens: N}`. The second is an assistant prefill. The third is sampling parameters: a non-default `temperature` or `top_p`, or any `top_k`, and on API version `2026-10-21` any value of any of the three. Claude Haiku 4.5 differs: it accepts `budget_tokens` and prefill on every API version, and the sampling parameters only on `2023-06-01`.

Rejected by Claude Haiku 5.5:

```json
{"thinking": {"type": "enabled", "budget_tokens": 2048}}
```